An agency developer asks Claude to run her project's build in Claude Desktop, connected to Claude for Government, and it can't because the build tool isn't on her freshly imaged laptop. Her colleague, an analyst with the same laptop image, has Claude process spreadsheets with Python without trouble.

The difference lies in where commands run. Code, which the developer is using, runs its commands with the software installed on the device. Devices used for Code therefore need whatever software the users' work requires, and IT should install it before handing them over. Cowork and Advanced file analysis in Chat, which the analyst uses, run their commands in the app's own virtual machine, and that virtual machine includes Python. The developer's fix is to have the build tool installed on the laptop itself.